The 30-second repeat is the only exception to one-time use of refresh tokens in Claude Platform Linked billing (beta). After a refresh token's first use, you may send it once more within 30 seconds to recover an answer that you lost. Sending it again after that window ends the customer's connection, the record tying their Claude organization to your user profile, and you have to link the customer again.